A maximum effort level per model can be set by an admin on Enterprise plans, and it caps the Claude Code effort level (how hard the model works) no matter which method would otherwise determine it. Levels above the cap are absent from the `/effort` picker. If a user requests one anyway with `/effort` or the `--effort` flag, Claude Code runs at the cap and tells the user so.